A portfolio manager lowers a growth rate in a forecast spreadsheet and notices that the valuation at the end does not move. Under the quality checklist of the initiating-coverage skill, part of the equity-research plugin in Anthropic's anthropics/financial-services repository, that workbook would not pass. The checklist's model functionality items require the XLS financial model behind an initiation report to be fully linked, so that changing an assumption updates the entire model. Four further checks go with it. The DCF (discounted cash flow valuation) must link to the assumptions and projections. There must be no circular references or errors. All important cells and ranges must be named. Sensitivity tables must work dynamically. The manager's unmoved valuation means the first item, that all numbers flow, needs fixing before delivery.